At a three-person subtitle-generation company, the admin who can accept terms prefers clicking to scripting and has just one AWS account to set up. The aim is to serve film distributors on Amazon Bedrock without their requests being retained.

The Amazon Bedrock console can request access to zero data retention (ZDR) for end customers. Sign in to the AWS account being set up, open **Trusted access programs**, and then:

1. On the **Zero Data Retention for Platforms** card, click **Request access**.
2. Click **Generate token** and copy the application token.
3. Click **Continue to Anthropic**. AWS opens the Anthropic Verification Portal.
4. Paste the token when the portal asks for it, and click **Continue**.

The admin then has 10 minutes to link the account in that browser. If the console page doesn't show the program or the **Request access** button, use the AWS CLI instead.